A product operations analyst, Mei, keeps a hand-built spreadsheet where she pastes customer comments and colors the rows by topic. She has lost track of which comment came from a support chat and which from a survey.

Claude can build an Excel workbook that organizes user feedback by theme, and the prompt can specify how it should look and work. After giving Claude her feedback, Mei writes:

```
Create a data workbook (Excel) organizing all the feedback by theme
with filters so I can dig into specific issues. Include the source
for each piece of feedback (Intercom, NPS, or interview) and use
professional formatting with frozen headers.
```

The filters let her look closely at one issue at a time, and the source label tells her whether a comment came from Intercom, an NPS survey response or an interview.